**Reading a linked billing refusal: two endpoints, two error forms**

With linked billing, a beta feature of Claude Platform OAuth, an app bills Claude API requests to a customer's linked Claude organization. When the API refuses such a request before Claude starts a reply, nobody is billed. What the app learns from the refusal depends on the endpoint.

The `/v1/messages` endpoint gives the most detail. The specific error code sits in `error.details.error_code`, and the `request-id` header carries the request ID:

```json
{
  "type": "error",
  "error": {
    "type": "billing_error",
    "message": "...",
    "details": {
      "error_code": "linked_organization_spend_limit_reached"
    }
  }
}
```

Linked billing's `401` and `503` errors are the exception, since they come without an error code. On `/v1/messages`, recognize them by HTTP status together with `error.type`.

The `/v1/chat/completions` endpoint never sends the linked billing error code. There, `error.type` is `invalid_request_error`, while `error.code` holds the error type, for example `billing_error`. The request ID arrives in `x-request-id`. A handler matches on the HTTP status and `error.code`, which is a coarser match: the two `402` errors look alike on this endpoint, and the `403` errors do too. Every cause that fits the status therefore needs checking.

One response ignores the split. A `401` for an access token uses the `/v1/messages` form and the `request-id` header on both endpoints, so a chat completions client must be able to parse that form as well.

On either endpoint, log the complete `error.message` and the request ID for each refused request.